doca-argus is a skill included in the NVIDIA DOCA plugin in the Claude marketplace. It is intended for a user who is deploying or operating the DOCA Argus Service. That service is a packaged runtime-security container on the BlueField side, and it watches two things for suspicious activity: the BlueField itself and the host attached to it.